"The vendor says it's safe" is one of the edge cases in the use-case-triage skill of the ai-governance-legal plugin, in Anthropic's claude-for-legal repository. The skill holds that vendor representations don't substitute for the company's own impact assessment. Claude is instructed to flag this in these words: "The vendor's position doesn't substitute for your own assessment — especially for anything in the elevated or high tier." Elevated and High are two of the plugin's governance tiers, alongside Standard.